# Troubleshooting Claude usage bundles

Usage bundles are discounted, prepaid usage credits for Claude Pro, Max, Ultra, and Team plans. Usage credits cover use of Claude beyond a plan's included limits.

## "I can't purchase a bundle"

Check whether usage credits are enabled, because that is a prerequisite for buying bundles. Once they are on, go to Settings > Usage at claude.ai/settings/usage, click "Buy usage," select a bundle size, and confirm the purchase.

## "I don't know how to claim the discount"

No separate action is needed. The discount for the bundle size you selected is applied automatically at checkout.

## "I bought a bundle, but the balance isn't going down"

This is expected while you are still within your plan's limits. A bundle does not replace included usage, which continues to work as it did before. Bundle credits apply only once you have exceeded those limits and have begun using usage credits.

## "I can't tell how much is left"

Look in your usage dashboard, which shows the bundle balance. The figure draws down as you use Claude beyond what your plan includes.

## "My extra usage is no longer discounted"

You may have reached the monthly purchase cap on discounted bundles, which is $2000 in value for Pro, Max, and Ultra plans and $3000 in value for Team plans. Usage credits remain available past the cap. Additional usage, however, is billed at standard usage credit rates without a discount.